**Questions from a team adopting Claude API citations**

The citations feature of the Messages API returns the passages that support Claude's claims. It is stable, all active models support it, and it is not available in Managed Agents.

*We send the same handbook with every request. Is there an alternative?*
Yes. The Files API lets you upload a document one time. Each citation request then names it by `file_id` in the document's source, as in `{"type": "file", "file_id": file_id}` in Python, where `file_id` is the `id` that the upload returned.

*Our retriever already returns ranked passages. Which feature accepts them?*
Use search results. This feature takes what a retrieval-augmented generation (RAG) pipeline finds and passes it to Claude as first-class content blocks with built-in citation support.

*Where does background information about a custom content document go?*
A custom content document is one whose citable chunks you supply as text blocks. Background belongs in `context`, which stands alongside `source`, `title` and `citations` at the outer level of the `document` block:

```python
{
    "type": "document",
    "source": {"type": "content", "content": [
        {"type": "text", "text": "First chunk"},
        {"type": "text", "text": "Second chunk"},
    ]},
    "title": "Document Title",
    "context": "Background that will not be cited from",
    "citations": {"enabled": True},
}
```

*Can an answer quote what we wrote in `context`?*
Citations are not drawn from it. Anything that should serve as citable evidence needs to be one of the blocks in `source.content`.

*Do citations still arrive when we stream?*
They do, one at a time. Each is delivered in a separate `content_block_delta` event whose `delta.type` is `citations_delta`, and your client adds it to the `citations` list of the `text` block in progress.